**Teaching Claude Tag a tool or a process**

An organization may want Claude to follow its incident-response runbook, or to know which Datadog endpoint to query for a given question. The way to teach it is to write those instructions down as a skill, the Claude Tag term for instructions covering one tool or one process. Anyone who knows the Claude Code skills format already knows the format here, since the two are the same. When one or several skills are packaged together, the package is called a plugin.